**Is there a checklist for good Claude Code plugin commands?**

The best practices summary in `plugin-features-reference.md`, part of the plugin-dev plugin's command-development skill in `anthropics/claude-plugins-official`, lists eight things plugin commands should do:

1. Use `${CLAUDE_PLUGIN_ROOT}` for all plugin-internal paths.
2. Validate inputs early.
3. Document plugin structure.
4. Integrate with plugin components.
5. Provide helpful error messages.
6. Handle edge cases.
7. Keep commands focused.
8. Test across installations.

`${CLAUDE_PLUGIN_ROOT}` in the first item is an environment variable, available in plugin commands, that resolves to the absolute path of the plugin directory. The components in the fourth item are the plugin's agents, skills and hooks.